A solo practitioner with no assistant has three chores left at the end of the day. He needs a blank lease to adapt, he wants a note about a recent case sent to his inbox, and he would like a one-line reminder of what "estoppel" means.

The CoCounsel Legal plugin for Claude is the wrong tool for all three. It runs Westlaw Deep Research for CoCounsel Legal subscribers and returns fully cited research reports. It is not meant for drafting legal documents, forms or templates, which covers the lease. Commands to execute tasks, such as "Send me an email about X case", are also outside its use. General legal definitions that don't require current authority are excluded too.

If he wanted to know how a doctrine is being interpreted and applied, that would be a suitable question for the plugin.